As shorthand for "no cap," the developer of a fantasy-football advice app writes 999999 into a workspace's `requests_per_minute`. Claude's Rate Limits API accepts the number, so the team's capacity chart now displays it as real headroom. The chart is wrong. A workspace override above the organization's limit for the same limiter type is stored, but the lower of the two values is enforced.

The response from the Set Workspace Rate Limits endpoint carries the organization's value in `org_limit`:

```json
{"type": "requests_per_minute", "value": 999999, "org_limit": 4000, "source": {"type": "workspace"}}
```

Here 4,000 requests per minute applies, and the chart should plot the smaller of `value` and `org_limit`. To simply follow the organization's limit, send `"value": null`, which clears the override. This Admin API endpoint isn't available on Claude Platform on AWS.